**Is there an appeal step in Claude Managed Agents? `auto` flagged a cleanup command as high-risk, and I figured the session would hold while I sent an "allow".**

No appeal exists for that call. When the server evaluates a call as high-risk under the `auto` permission policy, the denial is final and the tool does not run. A `user.tool_confirmation` event is accepted only for a call whose `evaluated_permission` is `"ask"`, so an "allow" sent for the denied call is rejected with a 400.

The session is not holding for you either. It neither pauses nor ends: the agent receives an error tool result with `is_error: true`, and the session keeps running. If a person should review that tool's calls before they run, set its policy to `always_ask`.